A hotel booking service filled in its permitted office and server networks for Claude months ago but never switched the restriction on. Now an admin plans to flip it on and assumes the entries are as the team left them.

That assumption needs a check. While a Claude organization's IP allowlist is off, a stolen credential can edit the list from any address. Those edits take force the moment someone enables the allowlist. The team should therefore review every range first, for example through the beta Admin API (header `admin-ip-allowlist-2026-10-22`, which the SDK sends). In Python:

```python
client = anthropic.Anthropic()

allowlist = client.beta.organization.ip_allowlist.retrieve()
print(f"ranges: {', '.join(allowlist.ip_ranges)}")
```

After confirming that each range belongs, an admin or owner turns the allowlist on in settings, since the API itself cannot do so.